**Is it true someone had Claude Fable 5.2 run a security audit for around half a day with well over a hundred subagents?**

Yes, by that customer's account. An unnamed customer quoted on Anthropic's AI agents solutions page said, "I had Claude Fable 5.2 run a 10–12 hour security audit." During the audit, the model sent out about 170 reviewer agents. It came back with three things: a write-up, pull requests containing fixes, and a policy proposal. Both the duration and the approximate agent count are the customer's figures for that one audit.